Fabric quantities have to be exact, so the developer of a Ruby sewing-pattern assistant wants Claude to pass its sums to a function in the app, which the Claude API calls a tool. Her notes describe the function's arguments in prose: two numbers and one of four arithmetic signs.

The Anthropic Ruby SDK expresses a tool's input as a structured data class. The class inherits from `Anthropic::BaseModel`, and each field is declared with `required`, followed by a name and a type. The two numbers become `Float` fields. The sign is limited to a fixed set of values, which is the job of `Anthropic::InputSchema::EnumOf`:

```ruby
class CalculatorInput < Anthropic::BaseModel
  required :lhs, Float
  required :rhs, Float
  required :operator, Anthropic::InputSchema::EnumOf[:+, :-, :*, :/]
end
```

She then attaches this class to her tool, a subclass of `Anthropic::BaseTool`, with the line `input_schema CalculatorInput`.